Subpoena / Legal Process is a response category in the legal-response skill of Anthropic's Legal Productivity Plugin, with four sub-categories: acknowledgment of receipt, objection letter, request for extension and compliance cover letter. The skill attaches a critical note to this category: "Subpoena responses almost always require individualized counsel review. Templates serve as starting frameworks, not final responses." A draft produced with `/legal-response subpoena` should be read with that warning in mind.